**`grep` is read-only. Shouldn't my harness be free to run several at once when my Claude API agent issues them via bash?**

`grep` itself is safe to parallelize, but bash hides that from the harness, the code that executes Claude's tool calls. Every bash call arrives as an opaque command string. The harness can't tell a parallel-safe `grep` from a parallel-unsafe `git push`, so it must serialize the calls and run them one after another.

Expose the searches as dedicated tools to lift that limit. Read-only tools such as `glob` and `grep` can be marked parallel-safe, and the harness can then schedule those calls together. Commands that still go through bash, `git push` among them, stay serialized.